An operations lead at an advertising agency keeps an inventory of every add-on her analysts use with Claude. Before entering a market research add-on, she needs the exact names of the functions it exposes.

The Morning Consult plugin for Claude provides eight of these functions, called tools. Its Claude Marketplace listing names them as follows:

```
morningconsult_active_tenant
morningconsult_data
morningconsult_datasources
morningconsult_list_tenants
morningconsult_query
morningconsult_search_metrics
morningconsult_search_questions
morningconsult_set_active_tenant
```

All eight share the prefix `morningconsult_`, which makes them easy to group in her inventory. Three have "tenant" in the name: `morningconsult_active_tenant`, `morningconsult_list_tenants`, and `morningconsult_set_active_tenant`. Two are named for search: `morningconsult_search_metrics` and `morningconsult_search_questions`. The remaining three are `morningconsult_data`, `morningconsult_datasources`, and `morningconsult_query`.